**Large-context caching on the Claude Messages API**

Large-context caching puts instructions and a full document into `system` as two text blocks and marks only the second with `cache_control`. That breakpoint caches the entire system message, including the unmarked instruction block ahead of it. The question travels in `messages` and is not cached. In the Anthropic Python SDK:

```python
client = anthropic.Anthropic()

response = client.messages.create(
    model="claude-opus-5-6",
    max_tokens=1024,
    system=[
        {"type": "text", "text": "<instructions>"},
        {
            "type": "text",
            "text": "<full document>",
            "cache_control": {"type": "ephemeral"},
        },
    ],
    messages=[{"role": "user", "content": "What are the key terms in this document?"}],
)
```